**We have a Claude Console organization for our API work. Can we use the Plugins API there to list plugin shares?**

You can't. The Plugins API, which includes List Plugin Shares (`GET /v1/organizations/plugins/{plugin_id}/shares`), is offered to Claude Enterprise organizations only. Claude Platform (Claude Console) organizations are excluded.

A second exclusion applies as well: organizations with HIPAA readiness enabled do not have the Plugins API. The endpoint therefore needs a Claude Enterprise organization without HIPAA readiness turned on. When a parent-level key uses the `organization_id` query parameter to read a child organization where the Plugins API is unavailable, the request returns a 404.